**In what order do turns go in an eval trace when Claude uses one tool and then answers? I'm writing the logger for the claude-api skill's eval report.**

Conversation order. A trace file (`traces/<id>_rep<k>.json`) is a JSON list of turns, and for a single tool use the `role` values run `system`, `user`, `tool_call`, `tool_result`, `assistant`. Every turn keeps its text in `content`:

```json
[
  {"role": "system", "content": "You help customers track orders."},
  {"role": "user", "content": "Has order 512 shipped?"},
  {"role": "tool_call", "name": "lookup_order",
   "content": "{\n  \"order_id\": \"512\"\n}"},
  {"role": "tool_result", "content": "{\"shipped\": true}"},
  {"role": "assistant", "content": "Yes, order 512 has shipped."}
]
```

Those five are the only allowed roles. The call and its result are separate entries, and the final answer follows them.